**Does hillclimb force its own optimization strategy on me?**

*I have firm views on which parts of my Claude-powered app may be touched. I've avoided `/claude-api hillclimb` because I assumed it prescribes what to change.*

It doesn't. The eval hill-climbing workflow holds firm opinions on a short list: read real transcripts, know which change caused which effect, keep a clean record of attempts, avoid tuning on scored cases, and report the test-set delta versus the starting point. Everything outside that list is yours to decide. That covers what is in scope to change, which change to try next, and whether to spend another round. For those decisions the workflow asks instead of assuming, and it proposes a concrete default with each question so you can accept it or choose differently.